A startup founder wants two features: text produced from a meeting's media while people are still talking, and an assistant that joins the call as a participant and records it. She has read that Zoom offers a transcription service and assumes it covers both.

It is the wrong tool for either, says the Scribe Transcription Pipeline use case in the partner-built Zoom plugin for Claude (anthropics/knowledge-work-plugins). Zoom AI Services Scribe is meant for input that is already a file or storage object, so the use case says not to use `scribe` for live in-meeting media stream ingestion, nor for bot-style participant join and raw recording. For her first feature it points to the `rtms` skill, which handles live media streams. For the second it points to the `meeting-sdk/linux` skill, which handles visible meeting bots.